**Q: Our Claude Science pilot went well. What changes for IT when we go beyond a couple of labs?**

In the scale phase of Anthropic's Claude Science adoption roadmap, Research IT moves from per-lab installs to a managed deployment pattern. That pattern has four parts:

- a standard daemon host per group (Claude Science runs locally as a daemon)
- a vetted network allowlist
- a curated skill catalog seeded from the pilot
- a defined set of compute-dispatch targets

On the science side, the skills and specialists that worked during the pilot are rolled out to additional groups, and the next wave of groups is onboarded. The roadmap adds that governance should be settled before scale, not after.